Whoever inherits a Claude API integration on Claude Haiku 5.5 will want to know how broken `thinking` blocks are handled in live traffic, how a new history edit gets caught in the build, and what raises a warning. A preserved-thinking migration report answers by stating what was set where for the production setting, the CI replay and the alert. Its final item, "Next step / approvals needed", names a measurement budget or an eval prerequisite, or says "no changes recommended", which counts as a successful outcome.